A support technician at an architecture firm gets a ticket asking which releases of the firm's Claude plugin exist. She has a terminal, a key and five minutes, and no wish to write a program.

A single curl command against List Plugin Versions in the Claude Plugins API answers it. She sets `PLUGIN_ID` to the Plugin's ID (prefixed `plugin_`) and `ANTHROPIC_API_KEY` to her Admin API key, which needs the `read:plugins` or `read:org_audit` scope:

```bash
curl https://api.anthropic.com/v1/organizations/plugins/$PLUGIN_ID/versions \
    -H 'anthropic-version: 2026-10-21' \
    -H "Authorization: Bearer $ANTHROPIC_API_KEY"
```

The key travels as a bearer token in the `Authorization` header. The reply lists versions newest first, 20 per page by default. The command works for Claude Enterprise organizations only; Claude Platform (Claude Console) organizations and organizations with HIPAA readiness enabled have no access to the Plugins API.